When Claude in one terminal messages a Claude Code session in another terminal on the same computer, the text does not go through Anthropic's servers. It travels locally, over a socket that Claude Code binds on your machine for the receiving session, called the session's inbox socket. If a session should no longer take in these local cross-session messages, set `crossSessionInbound` to `refuse` in its settings.